A contractor inherits an old scheduling service that signs its own Zoom tokens with a key and secret. The same company ships a video product, and the owner fears both need rewriting.

The scheduling service is the one affected. The `build-zoom-rest-api-app` skill in the Zoom plugin (anthropics/knowledge-work-plugins) warns that Zoom's Marketplace "JWT" app type for REST API access is deprecated and says to migrate to Server-to-Server OAuth, where a token is obtained from an account ID, client ID and client secret:

```javascript
// OLD (JWT app type - DEPRECATED)
const token = jwt.sign({ iss: apiKey, exp: expiry }, apiSecret);

// NEW (Server-to-Server OAuth)
const token = await getServerToServerToken(accountId, clientId, clientSecret);
```

The deprecation does not affect the JWT token signatures used in the Zoom Video SDK. If the video product is built on that SDK, its signatures fall outside this change.